**What Allow members to add previous Claude Science app work does not block**

**Allow members to add previous Claude Science app work** governs only what comes into the admin's own organization in Claude. Switching it off leaves members able to take the organization's work from the standalone Claude Science app and add it to another organization or account they use. Once added there, the copy follows the settings of that other organization or account, not those of the organization where the work was originally done.